`zoom-rest-api` is the skill that handles server-side Zoom resource management in the partner-built Zoom plugin for Claude. According to the plugin's Query Routing Playbook, which guides the `zoom-general` routing layer, API operations on meetings, users, recordings and reports belong to this skill. In the playbook's worked example of a Linux meeting bot, `zoom-rest-api` is included for meeting provisioning, since the bot has to auto-create meetings. The plugin is published in Anthropic's knowledge-work-plugins GitHub repository.